An empty memory store is a valid `memory_store` input for a dream in Claude Managed Agents. A dream is the job, in research preview on the Claude API, that builds a reorganized memory store from an existing store plus 1 to 100 past sessions. Developers who hold session transcripts but have no store yet should create an empty one first and then pass it in as that input.